**Recognizing an automatically approved spend limit increase**

Under an organization's auto-approval setting, a member's increase request can be granted automatically, lifting their per-user limit for the request's period by a fixed sum until that period ends. The Claude API records how much was added on top of the limit that stopped the member (`increase_amount`), the resulting limit (`amount`), and the ISO 4217 code for both (`currency`). The two figures are strings of non-negative integers in minor units. A request handled this way has a `resolution` whose `type` is `auto_approval`.